Import from claude.ai, a feature of Claude Desktop on third-party (3P), has a set of network hosts that includes `claude.ai`, `assets-proxy.anthropic.com`, and `storage.googleapis.com`. It uses them only while a user signs in to claude.ai and fetches an export in the import wizard. Importing an export file that has already been downloaded needs none of those hosts.